Mechanics at a bike-share company type requests such as "write up the repair ticket for this flat tyre," yet Claude answers generically and never touches the detailed ticket-writing guidance that the developer packaged for it. That guidance is an Agent Skill: a `SKILL.md` instruction file with `name` and `description` metadata. Its description reads only "Helps with bikes."

The metadata is the first place to look. Claude uses `name` and `description` when determining whether to trigger a Skill for the current task. At startup only the metadata of all Skills is pre-loaded, and `SKILL.md` is read once the Skill becomes relevant. These two fields are therefore particularly critical.

The description should clearly cover both what the Skill does and when it should be used, for instance: "Writes repair tickets in the workshop's format. Use when a mechanic reports a fault or a finished repair."